**Claude stopped replying in my Cowork project's chat**

*The project chat has gone quiet and nothing I type gets an answer. I'm wary of restarting because I don't want finished steps done twice.*

Restarting accounts for that. If your organization deploys Claude Desktop with its own model provider and has turned on the project coordinator, do this:

1. Open the project's settings.
2. Choose **Advanced**.
3. Choose **Restart** next to **Restart Claude**.

Claude begins a new conversation and sees which steps it had already taken, so that it doesn't repeat them.